A freelance developer wrote a script that names each Claude Code session after the current branch. She renamed one session by hand to match a client project, resumed it later, and found her chosen name replaced.

The script is a `SessionStart` hook that emits `sessionTitle`, the output field that sets a session's title. To avoid overwriting an existing name, it can first check the `session_title` field in its JSON input. That field holds the session's custom title and is present when one is set, for example with `--name`, `/rename`, a hook's `sessionTitle` output, or the Agent SDK's `renameSession()`.

She changes the script to emit `sessionTitle` only when `session_title` is absent. A session that nobody named can still have a generated title. That isn't a custom title and doesn't appear in `session_title`, so her script still names those sessions.